One afternoon is enough to produce a concrete map of detection coverage, according to Anthropic's "Preparing your security program for AI-accelerated offense." A security team runs a handful of small, safe tests and then checks which of them its current logging actually caught. The tests are mapped to MITRE ATT&CK, the standard vocabulary of attacker techniques, and they come from an open-source library called Atomic Red Team.